**Q: I've been assuming the Verified label on the Orbit by Postman plugin refers to Anthropic confirming who the developer is. Is that right? And where is it categorized?**

Yes, you have it right. In the Claude marketplace, Orbit by Postman API and MCP Server carries the developer tier Verified. The marketplace explains that tier this way: "Verified plugins come from developers whose identity Anthropic has verified." The label is therefore a statement about the identity of the developer behind the plugin. As for categories, the plugin, which discovers APIs using Postman Orbit, appears under two of them: Engineering and APIs.